**Q: My understanding is that science plans from the `k12-lesson-plan-creation` skill list the learning targets as three bullets rather than one combined objective. True?**

True. The skill, from Anthropic's GitHub repository anthropics/k12-teacher-skills, writes a science lesson's three-dimensional learning targets as three separate bullets, one for each dimension. Each bullet is labeled with the dimension's name spelled out in full:

- Science and Engineering Practice
- Disciplinary Core Idea
- Crosscutting Concept

So the labels use the full names instead of the abbreviations SEP, DCI and CCC. The skill's science guidance also says, "Do not merge dimensions into a single vague objective."